A developer who wants `cache_control` placed on the `tools[]` entry for desktop control in the Anthropic Python SDK supplies it at construction time. The computer toolset (`computer_toolset_20260801`) is implemented by subclassing the beta class `BetaAbstractComputerToolset20260801`, and the constructor option for this purpose is `tool_configs`. It is separate from `configs`, the option that turns individual tools off.

```py
class MyDesktop(BetaAbstractComputerToolset20260801):
    def __init__(self, backend, **options):
        super().__init__(**options)
        self.backend = backend

desktop = MyDesktop(backend, tool_configs={"cache_control": {"type": "ephemeral"}})
```